Network administrator Chen sees Claude for M365 send diagnostic traces to `api.anthropic.com` from head office. A subsidiary, set up as a separate organization with its own telemetry collector, sends no such traces, and she suspects a broken proxy rule.

The difference is expected. With a Claude account sign-in, the add-in can also send its traces, with fewer fields, to `api.anthropic.com`. Those requests carry the user's Claude account token, which identifies the account.

Three conditions must all hold first: the add-in has loaded the organization's settings, those settings name no custom collector (an OpenTelemetry collector the organization configures), and Anthropic's records show that the organization is not HIPAA-regulated. Claude for Government does not send these traces.

The subsidiary's settings name a custom collector, so the second condition fails and the add-in leaves that route unused. Chen has no proxy rule to fix for it.